With 14,400 school districts operating independently, there is no centralized approach to widespread educational challenges. Student data is also split among disconnected systems, which gets in the way of spotting struggling students and helping them in time. Both points are made in Anthropic's customer case study on Panorama, as background to that company's use of Claude for K-12 student data.